# Citation tags compared in the reg-gap-analysis skill

Every citation in a gap analysis produced under the reg-gap-analysis skill (AI Governance plugin, Anthropic's claude-for-legal repository) is meant to show where it came from. Citations drawn from model knowledge are split into three tiers instead of sharing one blanket "verify" label. Citations from elsewhere keep a tag naming their origin.

| Tag | Origin | Typical content | Treatment |
|---|---|---|---|
| `[settled]` | Model knowledge | Stable, well-known references unlikely to have changed | Verify before filing, at lower priority |
| `[verify]` | Model knowledge | Delegated or implementing acts, regulator guidance, standards, enforcement actions, case holdings, thresholds, effective dates, phase-in provisions | Should be verified |
| `[verify-pinpoint]` | Model knowledge | Article numbers, annex references, subsection letters, paragraph numbers, standard-clause references | Always verify against a primary source |
| `[Westlaw]`, `[EUR-Lex]`, `[regulator site]` or the MCP tool name | Research tool | Retrieved citations | Tag is kept |
| `[web search — verify]` | Web search | Searched citations | Tag is kept |
| `[user provided]` | The user | Supplied citations | Tag is kept |

For `[settled]`, the skill offers GDPR Art. 22, the existence of Regulation (EU) 2024/1689 as the EU AI Act, and the Colorado AI Act as C.R.S. § 6-1-1701 et seq. as examples.

Pinpoint citations stand at the opposite end, because the skill holds that they carry the highest fabrication risk. It singles out the EU AI Act, whose article numbers it says shifted during consolidation, and asks that each pinpoint cite to the Act be checked against the Official Journal text.

Claude is instructed never to strip or collapse these tags. The stated rationale is that tiering exposes the real verification work: "a reader who verifies everything verifies nothing."